Every few months, an operations technician at a media company sets aside an afternoon to generate fresh keys for the services that call Claude, update each deployment, and retire the old values. He also knows that any of those long-lived strings could end up pasted somewhere it shouldn't be.

Workload Identity Federation (WIF) on the Claude Platform removes that chore at its root. Instead of a static API key, a workload receives a short-lived, scoped credential that is issued at request time. Because the credential is issued when the workload asks for access, there are no static Anthropic credentials to create, rotate or leak. The workload proves who it is with an identity it already holds, for example a Kubernetes service account or an Azure managed identity. Anthropic made WIF generally available on June 17, 2026.